A bootcamp instructor wants students to see a chat bot answer a few typed words within one lesson, whether they type in capitals or not. The Zoom Team Chat chatbot example in the Zoom plugin (`anthropics/knowledge-work-plugins`) includes a simple command router for that. It reads `cmd`, the text the user sent, and tests it with `cmd.toLowerCase().includes(...)`, which makes the match case-insensitive.

There are three sample commands, checked in this order. `help` lists the available commands, `ping` replies "Pong! 🏓", and `demo` sends buttons through `sendMessageWithButtons`. Anything else is echoed back with a suggestion to type "help".

```javascript
else if (cmd.toLowerCase().includes('ping')) {
  await sendTextMessage(toJid, accountId, 'Pong! 🏓');
}
// ...
else {
  await sendTextMessage(toJid, accountId,
    `You said: "${cmd}"\n\nType "help" to see available commands.`
  );
}
```

The guide's testing checklist tries them as `/mybot help`, `/mybot ping` and `/mybot demo`.